Agent Skills launched on October 16, 2025 as a beta, identified as `skills-2025-10-02`. Anthropic presented them as a new way to extend Claude's capabilities. Each Skill was an organized folder of instructions, scripts, and resources, and Claude loaded it dynamically to perform a specialized task. The launch carried one stated requirement: Skills needed the code execution tool to be enabled.